Somewhere in a fitness app's workout-plan generator sits the line `if err.to_string().contains("rate")`, which decides whether to show users a "busy, try again soon" banner. It depends on the wording of an error message, which is the one thing the Claude API Rust SDK (beta) says never to match on.

The SDK provides types for this decision. A failed call returns a `CallError`, whose variant says what sort of failure occurred. When the variant is `CallError::Api`, the error inside has a `kind()` method that returns an `ApiErrorKind`. One import brings in both:

```rust
use anthropic::{ApiErrorKind, CallError};

match client.messages().create(params).await {
    Ok(message) => println!("{}", message.text()),
    Err(CallError::Api(error)) if error.kind() == ApiErrorKind::RateLimit => {
        eprintln!("Busy, try again soon: {error}");
    }
    Err(error) => return Err(error.into()),
}
```

Printing or logging `{error}` is fine; branching belongs to the variant and `kind()`.